**The Orion Plugin for Claude: Purpose and Scope**

Orion Advisor Solutions lists a plugin called Orion in the Claude marketplace. It links Claude to two of the company's systems. The first is Orion Connect, Orion's portfolio accounting solution. The second is Redtail, Orion's CRM (customer relationship management system). Orion's stated goal is that advisors can "move from question to answer without leaving the conversation."

The intended users are advisors, advisory teams and operations staff who want to spend less time assembling information and more time advising. Orion describes the work that the plugin is meant to replace as pulling reports, cross-referencing systems and reconstructing context before every client touchpoint. With the plugin, Orion says, advisors and their teams can simply ask Claude.

The listing names four main uses, which bring portfolio data and CRM data together in Claude:

1. Preparing for client meetings.
2. Capturing follow-ups.
3. Prioritizing the opportunity pipeline.
4. Turning reports into talking points.

Two of these uses sit on either side of a client meeting, with preparation before it and follow-up after it. The third concerns business opportunities, and the fourth concerns the review of a report.

On access, Orion's listing makes one statement that covers both connected systems: "The plugin respects your existing Orion and Redtail permissions."